`settings.enabled` is a Boolean attribute of the `anthropic_beta_claude_tag_slack_workspace` resource in the Anthropic Terraform provider. It says whether Claude is on, and null clears it. The workspace value does not decide every case: a channel set to `true` has Claude turned on in it even when the workspace it belongs to stores `false`.

```terraform
resource "anthropic_beta_claude_tag_slack_workspace" "example_beta_claude_tag_slack_workspace" {
  id = "slws_01Hq8TzW5mKc2YbX7vNd4RfJ"
  settings = {
    enabled = true
  }
}
```